**Reading a `<hook name> hook failed` notice**

A session or subagent that carries on while Claude Code's transcript shows stderr under `<hook name> hook failed` can be the result of exit code 2 from a synchronous `SessionStart`, `PostModelSwitch`, or `SubagentStart` hook. The first two put the notice in the terminal transcript; for the third, look in the subagent's transcript. None of these events can be blocked. The same holds for `SessionEnd`, `CwdChanged`, `FileChanged`, and `PostCompact`, where exit 2 does nothing beyond displaying stderr to the user.